# Troubleshooting: Questions from Users of Your Claude Connector

These entries are for developers who have built a Model Context Protocol (MCP) server for Claude and now field questions from its users.

**"I was told to use an MCP server, but Claude shows a connector."**
Nothing is wrong. Once someone adds an MCP server to Claude, it appears to them as a connector. MCP is the open standard behind Claude's connectors.

**"I signed in to one connector. Why does a second one need authentication too?"**
This is by design. Each person authenticates each connector individually.

**"My colleague reaches a folder through the connector, and I can't."**
Compare the two accounts on the external service. A user's permissions through a connector mirror that user's access on the service, so two people with different access there get different access through Claude.

**"How do I stop using this connector?"**
The user can disconnect at any time. Individual authentication, mirrored permissions, and the ability to disconnect are controls that every person using a connector keeps.

**"I can't tell whether this tool will change my data."**
Check the tool's annotations on your server. All MCP tools must declare both `readOnlyHint`, meaning the tool only reads data, and `destructiveHint`, meaning the tool can modify or delete data. A tool that declares only one of them, or neither, does not meet the requirement. Add whichever is missing, because Claude and users both rely on reading these hints to understand which actions a tool can take.